**Incident review: the week our recipe assistant stopped crediting recipes**

*Background.* Our cooking assistant runs claude-opus-5 on the Claude Messages API. A nightly job pre-fetches popular recipes, and we place them at the top level of the user message as `search_result` blocks, the placement suited to pre-fetched or cached content. (Content looked up at runtime would come back from a custom tool instead; Claude cites either kind automatically when citations are enabled.) Under each answer we show the `title` and `source` from Claude's citations, which are the same strings we put in the blocks, such as an internal recipe ID.

*What happened.* Two changes shipped together, and the credits mostly vanished.

*Cause one.* A refactor removed the `citations` key from the block builder. Leaving it out does not mean "on": citations default to disabled. The fix restored the object with its boolean `enabled` field:

```json
"citations": {"enabled": true}
```

An early patch added it only to dessert recipes. We widened it to every block, because all search results within one request have to share a single setting.

*Cause two.* The prompt had been rewritten to demand JSON and nothing else. Under that instruction a response might carry few citations or none. We went back to asking the cook's question in plain words.

*What we did not need.* One proposal was to add "please cite your sources" to the prompt. No such wording is required. Once citations are enabled, they attach to whichever response text blocks draw on the supplied recipes.